Being told by Claude Code to refresh your Google Cloud credentials, on Claude Models on Google Cloud (Anthropic managed), means repeating the credential step of setup. Anyone authenticating with a service account key file switches to a new key. Anyone signing in with a Google account reruns `gcloud auth application-default login`, leaving `GOOGLE_APPLICATION_CREDENTIALS` unset so that the saved credentials are used. This procedure handles the error `Google Cloud credentials expired or invalid` when its text asks for a refresh.